Four questions show whether your tools can read attestation history and current security control results for a claude.ai organization. Is it on Claude Enterprise? Is Security posture available to it? Has its parent organization enabled the Compliance API? Do you hold a Compliance Access Key with the scope that matches what you want to read? The first three make the Activity Feed record attestation activities and the Security posture endpoint serve results, and the key lets you read them. A yes to all four still leaves some organizations with a 404 from the endpoint.